# Code Review: Least Privilege for an Agent SDK Container

A pull request launches an Agent SDK application that only needs to analyze code:

```bash
docker run -v /path/to/code:/workspace agent-image
```

**Comment 1: apply least privilege.** The agent should have only the capabilities its task requires. In practice, mount just the needed directories and prefer read-only, send network traffic through a proxy that permits specific endpoints, let that proxy inject credentials instead of exposing them directly, and drop Linux capabilities.

**Comment 2: nothing limits privileges.** Add `--cap-drop ALL`, since capabilities like `NET_ADMIN` and `SYS_ADMIN` could enable privilege escalation. Add `--security-opt no-new-privileges` so processes can't gain privileges through setuid binaries, and `--user 1000:1000` to run as a non-root user.

**Comment 3: consider a custom seccomp profile.** Seccomp restricts which syscalls are available. Docker's default blocks roughly 44, and a custom profile passed with `--security-opt seccomp=...` can block more.

**Suggested revision:**

```bash
docker run \
  --cap-drop ALL \
  --security-opt no-new-privileges \
  --security-opt seccomp=/path/to/seccomp-profile.json \
  --read-only \
  --tmpfs /tmp:rw,noexec,nosuid,size=100m \
  --tmpfs /home/agent:rw,noexec,nosuid,size=500m \
  --network none \
  --memory 2g \
  --cpus 2 \
  --pids-limit 600 \
  --init \
  --user 1000:1000 \
  -v /path/to/code:/workspace:ro \
  -v /var/run/proxy.sock:/var/run/proxy.sock:ro \
  agent-image
```

The socket mount assumes a proxy running outside the container.

**Comment 4: optional follow-ups.** Two further hardening options aren't in the revision. `--userns-remap` maps the container's root to an unprivileged host user and limits the damage from a container escape, but it requires daemon configuration. `--ipc private` isolates inter-process communication to prevent cross-container attacks.